# Why the agent and its environment are separate objects

Claude Managed Agents, a beta feature, splits its configuration in two. The agent definition holds the model, the prompt and the tools. The environment determines where those tools and the agent's code run: either a cloud environment, where Anthropic runs the sandbox, or a self-hosted sandbox on your own infrastructure.

This split is what keeps a move to self-hosting small on the application side. The agent stays as it is. You create an environment of type `self_hosted`, then reference its ID in new sessions and deployments. Your application goes on authenticating as before, whether it uses an API key, AWS credentials or Google Cloud credentials. Skills and MCP servers come along too.

The new piece of running software is the worker, a program that carries out the agent's bash and file tool calls on your machines and returns each result. A cloud environment had no need for one. On Claude Models on Google Cloud (Anthropic managed), running a prebuilt worker is not an option, and you write the worker yourself.

An unchanged agent definition does not mean that every capability survives, since some capabilities belong to the cloud environment. Four of them stop working after the switch:

- session resources of type `file` and `github_repository`
- repository skill discovery
- environment variable credentials in vaults
- the runtimes and packages preinstalled in a cloud sandbox

Two items that sound alike deserve a careful reading. Your skills carry over, while repository skill discovery does not. Likewise, the credentials your application uses carry over, while environment variable credentials in vaults do not.